Malik, an operations analyst at a game studio, adds the label "Prototype" to an official list for Claude projects this morning. The response shows a date from months earlier, and he suspects a bug in his logging.

The date can be correct. The Add Project Tag Value endpoint of the Claude Admin API, in beta for eligible Claude Enterprise organizations, returns a `BetaProjectTagValue` object describing one value of a project tag key. Its `created_at` field is the RFC 3339 datetime at which the tag key first had this value. That first moment counts whether the value was added to the list or set on a project.

If a teammate set "Prototype" on a project months ago, `created_at` reflects that earlier time. Malik shouldn't treat the field as the time of his own call; to log when his script ran, he records that himself.